**Platforms for Claude's multilingual support**

Seven platforms offer Claude's multilingual support, its ability to work in many languages, and the status is stable on all of them. Three list it for both the Messages API and Managed Agents: the Claude API, Claude Platform on AWS and Claude Models on Google Cloud (Anthropic managed). The remaining four list it for the Messages API: Amazon Bedrock, Amazon Bedrock (bedrock-runtime), Claude Models on Google Cloud (Google managed) and Microsoft Foundry.